**Tokyo office: which setting takes the daily risk check off UTC?**

*I searched the `risk_detection` keys in self-hosted Claude Managed Agents and found nothing about time zones.*

It lives under `console` instead. The key is `console.timezone` (environment variable `CMA_CONSOLE__TIMEZONE`), its default is `UTC`, and it takes an IANA time zone name. By default, the daily check runs at 6:00 AM UTC. For Tokyo, put this in the server's settings file and then apply the change:

```yaml
console:
  timezone: Asia/Tokyo
```

Expect a second effect: the times shown in risk detection emails follow the same setting. On Docker Compose and Kubernetes, use the file, not the variable.